If some of your self-hosted Claude Managed Agents servers still run a release without risk detection, begin by upgrading all of them. With every server on a release that has the feature, connect an SMTP server a single time, on the server, and then check delivery with test emails to your recipients. Only after those three jobs do you switch on risk detection for the agents, the feature that emails you about paused agents and new high-risk sessions.